**A conversation about pass, fail and severity in attestation events**

Two engineers are planning how to store Compliance API Security posture activities as Open Cybersecurity Schema Framework (OCSF) 1.6.0 events.

**Mara:** An `org_security_control_attestation_updated` activity arrived with `status` set to `completed`. I want to put that in OCSF's `status_id` so the dashboard shows the control as passing.

**Deon:** Anthropic's mapping says not to map `status` to `status_id`, or to any pass or fail value. An attestation is a person's statement about a control. It is not the result of a check.

**Mara:** Where does the value go, then?

**Deon:** It is data about the entity. These activities use the Entity Management class, which reports an operation on a managed entity, and the entity here is the organization's attestation for a security control. You copy `status` unchanged into `entity.data.status`. The attestation's end date, `review_date`, goes next to it in `entity.data.review_date`, and `control` becomes `entity.uid`. The earlier value, `previous_status`, goes to `unmapped.previous_status`.

**Mara:** How is the class itself identified?

**Deon:** With four constants. `class_uid` is `3004`, and `category_uid` is `3`, which is Identity & Access Management. `entity.type_id` is `99` for Other, and `entity.type` is the string `Security control attestation`.

**Mara:** I would still like a lapsed attestation to stand out. Can the converter raise `severity_id` for those?

**Deon:** Leave it at `1`, Informational, on every Security posture event, whatever the action was. If a lapse should raise an urgent alert, write a detection rule for it and set the alert's priority in that rule.